Every month, the CTO of a growing fintech startup asks twelve engineers, each on a personal Max plan, to fill in a spreadsheet about how much they use Claude Code. He also emails configuration changes around and wishes that everyone signed in with the company login.

A Team or Enterprise plan covers all three needs. The Claude Code analytics dashboard and contribution metrics give usage visibility in place of the spreadsheet. Server-managed settings let him configure Claude Code at the organization level. SSO provides single sign-on. Among Claude subscription plans, these features are available on Team and Enterprise but not on Pro, Max, or Ultra.

Engineers should sign in with their claude.ai accounts, because server-managed settings configured in a Team or Enterprise organization don't reach a session that authenticates with an Anthropic Console API key.